A regulatory affairs specialist has been asked to brief her steering committee on what United States oversight of an AI product could involve, and she wants a list that goes beyond the initial filing. Anthropic's Enterprise AI Transformation Guide for Life Sciences names six key considerations for FDA oversight: pre-market submission requirements, clinical validation, labeling, post-market surveillance, adverse-event reporting, and managing modifications under a predetermined change control plan. The list covers more than the period before launch, since surveillance, adverse-event reporting and modifications continue once a product is in use. These considerations matter because, per the guide, AI that meets the definition of a medical device, including software as a medical device (SaMD), requires FDA clearance or approval before deployment. She can structure her briefing around the six items, noting the guide's advice to plan for future oversight even if first applications don't qualify.